**Q: While debugging a Claude Desktop host key error, my ssh flatly refuses an unknown host key and never prompts me. Can I just pull the key from the server and add it myself?**

Don't fetch it over the connection that you're checking. Get the machine's `known_hosts` line from whoever manages that machine. The `known_hosts` file is where host keys are saved on your computer.

Add the line to your own `known_hosts` file, and use the name from `ssh`'s message as the line's hostname. Read that name carefully, since it can be a jump host and not the remote machine. Then run `ssh` again. Once it accepts the key that you checked, retry in Claude Desktop, and get Desktop's logs if Desktop still refuses the key.